**Q: Claude sometimes reports things in my images that aren't there. I figured prompt tricks only matter for text, so is there anything I can do?**

Prompt engineering carries over to images. The Claude Cookbook notebook "Best practices for using vision with Claude" (May 8, 2024) says hallucination issues can be fixed with traditional techniques such as role assignment, which means telling Claude what kind of expert it is before asking the question.

In the notebook, whose Python code calls `claude-opus-5-5`, Claude first reported 10 dogs in a photo of 9. The revised prompt opened with "You have perfect vision and pay great attention to detail which makes you an expert at counting objects in images" and also asked for step-by-step thinking. Claude then answered 9.